`campaign-strategist`, included in the ActiveCampaign plugin for Claude, plans, generates, edits and troubleshoots email campaigns. According to the plugin's listing in the Claude marketplace, its uses include creating or drafting a campaign, rewriting an existing one, copying a past send, planning email content and choosing the audiences for a campaign.